# How to Set Up Per-Speaker Audio Capture in the Zoom Video SDK for Windows

These steps follow the raw audio capture guide in the Zoom plugin from Anthropic's knowledge-work-plugins repository. They suit an application that transcribes each speaker separately from raw PCM (uncompressed) audio.

1. **Pick the callback.** The delegate interface `IZoomVideoSDKDelegate` offers three raw audio callbacks: `onMixedAudioRawDataReceived` for all participants combined, `onOneWayAudioRawDataReceived` for a single user's audio, and `onSharedAudioRawDataReceived` for sound from a screen share. According to the guide, the one-way callback is best for transcription per speaker.

2. **Override it in the delegate.** The callback passes both the audio and an `IZoomVideoSDKUser*` for the user it came from. In the guide's example, the delegate forwards them to its `AudioCapture` helper object:

```cpp
void onOneWayAudioRawDataReceived(AudioRawData* data,
                                   IZoomVideoSDKUser* user) override {
    m_audioCapture->OnUserAudio(data, user);
}
```

   The guide warns that per-user audio requires special setup.

3. **Connect audio on join.** When audio is not connected, no audio callbacks arrive. The guide's remedy is to start audio from `onSessionJoin`:

```cpp
void onSessionJoin() override {
    sdk->getAudioHelper()->startAudio();
}
```

4. **Watch mute status.** If the captured audio turns out silent, the guide attributes it to nobody speaking or to all participants being muted. Check `onUserAudioStatusChanged` to learn the mute status.